Marisol coordinates a community theater's spring season, and the job stretches over weeks: casting notes, rehearsal plans, a program to draft. She wants to work through it together with Claude instead of firing off a single question and walking away with a single reply.

Claude Cowork is the product to look at. The Claude Help Center sums it up in one line: "Collaborate with Claude on shared workspaces and long-running tasks." Both halves match her situation, since she wants a shared place to work with Claude and her task runs long. To begin, she can open the Claude Cowork collection in the Claude Help Center, which holds 13 articles, and read "Get started with Claude Cowork" followed by "Use Claude Cowork safely."